# Review of a draft plan for moving a personal Claude account into a Team organization

A colleague wrote this plan for migrating a personal Claude Pro account. Each line gets a comment, and the comments apply equally to Enterprise organizations.

> 1. Try the move, and undo it if something looks wrong.

A move can't be reversed. The time to inspect is the last screen, which lists what will and won't move. Nothing changes until you click "Move now."

> 2. Tick only the work chats.

There's no way to pick which chats move. An admin-started move on Enterprise wouldn't differ, because both paths move the same content.

> 3. Keep editing my Claude Docs and Claude Sheets afterward.

They don't move, so export them first. Docs export as Word, PDF, Markdown, or Google Docs.

> 4. Connected apps carry on as before.

Connections to apps and services are turned off. Write down the list now and reconnect each from the organization account. Custom connectors you added yourself need adding again, if the organization's policy allows them.

> 5. Republish my chat-made artifact if its link breaks.

A published legacy artifact (one made in a chat) loses its public link permanently, and publishing one isn't available on Team and Enterprise plans. Save a copy. Public share links to chats also end permanently, and pending share invites don't move, so send that content another way.

> 6. Ask Claude about an old chat to confirm that everything arrived.

One search is a weak test. Claude rebuilds its search index the first time it searches past chats in the new organization and may miss things at first. If chats still look missing, sign out, sign back in, and search again.